**The Google Merchant Center - Automations.app plugin comes with a dozen skills, right?**

No, the count is 9. The plugin's listing in the Claude marketplace on claude.com says that Google Merchant Center - Automations.app "includes 9 instruction-only skills," so all nine of them are described as instruction-only. The same listing gives the plugin's purpose as auditing product feeds, diagnosing disapprovals and missing free-listing visibility, and prioritizing catalog, shipping and promotion fixes. It does that work, the listing says, from Merchant Center exports or authorized read-only reports.